**One gcloud credential line for either Google Cloud route**

Running `gcloud auth application-default print-access-token` yields the token that a Claude token-counting request presents to Google Cloud, placed in this header:

```
Authorization: Bearer $(gcloud auth application-default print-access-token)
```

A developer switching between Google's two hosts keeps that line unchanged, and the sample URLs on each side point to `locations/global`. The routes with this common setup are the Google managed one, served from `aiplatform.googleapis.com`, and the Anthropic managed one, served from `claude.googleapis.com`.